**Q: We've always rolled our own summarizer for long-running agents because I thought the Claude API had nothing for this. Still true?**

No. The Claude API provides compaction natively as the `compact_20260112` context edit, used with the beta `compact-2026-01-12`. Compaction summarizes a long conversation and replaces the earlier turns with that summary, so the agent keeps working from a much smaller context. You list the edit under `context_management` rather than writing your own transcript rendering and summarizing call.

Compaction handles all context growth, including the agent's reasoning text and user back-and-forth, not only tool results. It has costs: the summarizer model runs, so you pay for inference, and the summary preserves key decisions and facts but may drop specific numbers or exact phrasing.